**We pushed `HTTPS_PROXY` through Claude Code managed settings, and we also use the built-in GitHub connector. Is there any evidence on the device that either one got a proxy?**

Both leave a trace in `main.log`, in the logs directory of Claude Desktop on 3P (third-party inference).

Proxy variables that come from Claude Code managed settings appear in a line that names the variables set or replaced, and the settings file they came from. That tells you which file supplied your `HTTPS_PROXY`.

For the built-in GitHub connector, find the `[github-mcp] bundled server connected` line. When it lists `HTTPS_PROXY` under `envKeys`, a proxy was handed to the connector.